**Q: I need Claude to count things in photos and get it right. Any trick to how I should word the request?**

Give Claude a methodology instead of a bare question. Ask it to identify and number each object, then check its total with a different counting method. This prompt, sent with the image through the Claude API, does that for marbles:

```
Analyze this image of marbles and determine the exact count using this methodology:
1. Begin by identifying each unique marble one at a time. Assign each a number as you identify it.
2. Verify your result by counting with a different method. Start from the bottom-left corner and work row by row, from left to right.
What is the exact, verified number of marbles in this image?
```

Replace "marbles" with whatever objects you are counting.